Watering schedules for a chain of greenhouses come from an agent that works through sensor readings plot by plot, and its developer wants a stronger model to check the plan mid-run. The company uses Claude Models on Google Cloud (Anthropic managed). A colleague suggested this Claude Managed Agents setting for the agent's `multiagent` block:

```
"advisor": {"type": "enabled", "model": ...}
```

The feature she wants is the advisor tool, which lets a faster executor model consult a higher-intelligence advisor model during generation. On Claude Models on Google Cloud (Anthropic managed), it is in beta through the Messages API, the only API listed for it there. Managed Agents is not listed on that platform, so the colleague's setting is the wrong route. She adds a tool of type `advisor_20260301`, with the advisor model, to the `tools` of her Messages API request and sends the beta header `advisor-tool-2026-03-01`.